**Launch checklist beyond throughput for a legal summarizer**

*We've parallelized our Claude API calls and speed is solved. What else belongs on the go-live list?*

Add two items: liability and input formats.

On liability, understand the legal implications of mistakes. An error in a summary could lead to legal liability for your organization or your clients. Attach disclaimers or legal notices stating that the summaries are generated by AI and should be reviewed by legal professionals.

On formats, check your data extraction pipeline, the code that turns files into text for Claude. A prototype may handle only PDFs, but real documents might arrive as PDFs, Word documents, text files or other types. List every format you expect to receive and confirm the pipeline can convert each one.